**Q: What does Claude Cowork actually do? Is it just chat with file uploads?**

It goes further than answering questions in a chat. Claude Cowork takes on whole tasks across your files and the tools you have connected, and what it delivers is finished work. It reads from your folders and from the services you connect, carries out the job over many steps, and saves the result somewhere you can open it. For instance, you could ask it to turn the research in a folder into a one-page brief. Cowork would read the material, work through the task, and leave the brief saved for you.